A real-estate listing assistant on Claude Managed Agents shows each reply twice: once as live text and again when the finished message arrives. The developer tried removing duplicates by comparing strings, which fails whenever the live text is shorter than the final one.

Matching by ID is the reliable approach. With event deltas (beta), which preview response text during generation, three identifiers always hold the same value: `event_start.event.id`, each `event_delta.event_id`, and the `id` of the buffered `agent.message`.

```text
event_start     {"event": {"type": "agent.message", "id": "sevt_01abc..."}}
event_delta     {"event_id": "sevt_01abc...", "delta": {"type": "content_delta", "index": 0, "content": {"type": "text", "text": "..."}}}
agent.message   {"id": "sevt_01abc...", "content": [...]}
```

She tags the on-screen bubble with the ID announced in `event_start`. When an `agent.message` with that `id` arrives, it replaces the bubble's content and no second bubble is added.